Priya, an infrastructure engineer at a logistics startup, keeps her company's cloud setup in Terraform files. She wants her team's area in the Anthropic organization declared in those files too, and she needs to know the least she has to write.

The Anthropic Terraform provider covers this with the `anthropic_workspace` resource, which manages a Workspace. `terraform init` installs the provider from the Terraform Registry for any configuration that uses `source = "anthropics/anthropic"`, the only official address. The resource has one required argument, `name`, a String:

```terraform
resource "anthropic_workspace" "example_workspace" {
  name = "Workspace Name"
}
```

Six arguments are optional: `data_residency`, `deletion_protection`, `display_color`, `external_key_id`, `tags` and `user_profile_id`. The provider is in public beta, and Anthropic warns that breaking changes may require updates to a configuration like Priya's.